Claude Platform on AWS and Amazon Bedrock both support the browser and computer use SDK toolsets in beta, yet neither model list contains the other. The toolsets are Python and TypeScript classes for agents that operate a browser or desktop. Of the two platforms, only Claude Platform on AWS has Claude Fable 5.2, Claude Opus 5.6 and Claude Sonnet 5.6, and only Amazon Bedrock has Claude Mythos 5.1 and Claude Mythos 5.